**Controls that keep pace with a growing skills library**

So that quality and access controls keep up as a Claude skills library grows, one media agency relies on two measures. First, each skill is assigned a designated owner, and changes need that owner's review and approval before going live. Second, a skill cannot retrieve more than its user is already authorized to see, which keeps data isolated by design. Anthropic's case study describes both as part of the Claude Cowork deployment at Brainlabs.